Letting a held tool call run, or refusing it, is a two-part job in a PHP client for Claude Managed Agents. First comes the decision, from a function you implement, here `approve()`: prompt a person or apply a rule, and refuse when nobody is watching. Second comes delivery: `'allow'` or `'deny'` plus the paused event's ID, wrapped in `ManagedAgentsUserToolConfirmationEventParams` (PHP SDK 1.0.0 or newer, beta namespace).

```php
$verdict = approve($event) ? 'allow' : 'deny';
$client->beta->sessions->events->send($session->id, events: [
    ManagedAgentsUserToolConfirmationEventParams::with(
        result: $verdict,
        toolUseID: $event->id,
    ),
]);
```